What you see on screen tells you the next move when retiring the old tunnel client (container ID `$OLD`) in favor of the one reading the new connect token (`$NEW`) on a Docker Compose host of a Claude Enterprise MCP tunnel. Use the shell where both variables were set.

```bash
sleep 5; docker logs "${NEW:?}" 2>&1 | grep "at capacity" ||
  { docker logs "$NEW" 2>&1 | grep "relay authenticated" && docker stop "$OLD" && docker rm "$OLD"; }
```

Silence on the first run means try once more. Silence twice, or `at capacity`, leaves the old client untouched, and you remove the second client. The one message that lets `docker stop` and `docker rm` proceed is `relay authenticated`.